A clean financial model built from scratch, live in Excel, takes two inputs in Claude's Model Builder plugin: a ticker and an assumption set. The result can be a discounted cash flow (DCF), leveraged buyout (LBO), three-statement or trading-comps model. The component that does this is named `model-builder`, and updating an existing coverage model falls outside its intended use.